**From what I remember, the Unwrap plugin can only search groups, and it has no tools for building them. Am I remembering that properly?**

That memory is off. Unwrap, the customer feedback plugin in the Claude marketplace, lists six tools with "group" in the name, and only two are searches: `search_groups` and `search_actionable_groups`. Three others refer to a group build, namely `prepare_group_build`, `confirm_group_build` and `get_group_build_status`. The sixth is `get_group_insights_playbook`. The listing doesn't define what a group is in Unwrap or describe how the six tools are called, but the names cover searching, an insights playbook, and preparing, confirming and getting the status of a build.